Months into a building project, a construction-log assistant on Claude Models on Google Cloud (Anthropic managed) carries far more history than it needs. The developer already has code that condenses old entries and looks for a way to overwrite the early turns with the result.

A message thread (beta header `message-threads-2026-08-12`) is append-only, so stored turns can't be replaced. Compacting means starting a new thread from the summary. The assistant sends its summary as an ordinary message in a create request, together with `system` and `tools`:

```json
"messages": [{"role": "user", "content": "Summary of the project so far: ..."}],
"thread": {"type": "create"}
```

Later turns continue from the new response `id`. A summary written in the app's own code requires no beta header beyond the one for threads, and it works on every model and platform that supports them.